The classification of each offering sets how many Claude Platform user profiles you need, if you are one of two kinds of platform. One kind offers end customers Enterprise Frontier Safeguards. The other offers them zero data retention on certain models. In either case, classify each offering first. User profiles are the records that let Anthropic tell an end customer's Claude API requests apart from yours and from other customers'.